Yuki, a materials scientist, had one carefully tuned helper for crystallography questions in the old Claude Science desktop app. She still has a text file with its instructions and a list of the skills it used, and she would rather rebuild it by hand in Claude.

In the desktop app, now closed, that kind of helper was a Specialist. To recreate a Specialist yourself in Claude Science in Claude, you make a new plugin with the same skills and instructions. Yuki creates a plugin, gives it the skills from her list, and adds the instructions from her file. Once it exists, Claude uses those skills and instructions when they match the task at hand, or when she picks a skill herself.